`urls` ties an OAuth authorization server to the MCP servers that it protects, within an `agent_identity.wag.authorization_servers` entry in self-hosted Claude Managed Agents. Its values are URL prefixes. For a prefix to match, the scheme, host and port must be the same, and the path is compared in whole segments. A prefix written with no path, such as `https://mcp.example.com`, covers every path on that scheme, host and port.